A logistics company runs its shipment-tracking agent on its own hardware and wants to stop the agent's code from contacting arbitrary sites. The developer has read about an allowlist of hosts in the environment settings and assumes it will cover this machine.

That allowlist belongs to `limited` networking in Claude Managed Agents (beta), and those network limits apply to cloud environments. For a self-hosted sandbox, where the agent's tools run on infrastructure the company controls, the developer sets the equivalent limits on the sandbox's traffic in the company's own firewall.

The firewall leaves a gap: it does not limit the MCP servers an agent declares. The developer therefore reviews each MCP server declared on the agent, and also reviews any MCP servers that the logistics application sets for an individual session.